Kenji reruns his Python notebook many times a day, and his habit is to comment out the Pinecone index creation line after the first run and count to ten before connecting. The Claude Cookbook's February 2024 notebook "Retrieval-augmented generation using Pinecone" replaces both habits with code. It lists the existing index names, creates the index only when the name is missing, and checks readiness once per second until initialization finishes.

```python
import time

index_name = "amazon-products"
existing_indexes = [index_info["name"] for index_info in pc.list_indexes()]

if index_name not in existing_indexes:
    pc.create_index(
        index_name,
        dimension=1024,
        metric="dotproduct",
        spec=spec,
    )
    while not pc.describe_index(index_name).status["ready"]:
        time.sleep(1)

index = pc.Index(index_name)
```

In this code, `pc` is the client from `Pinecone(api_key=PINECONE_API_KEY)` and `spec` is `ServerlessSpec(cloud="aws", region="us-west-2")`. The last line connects to the index, whether it was just created or already existed, so Kenji can rerun the cell unchanged.